**I turned the launcher option on in Claude Desktop on 3P. Now how do I tell it which program our launcher actually is?**

You name it in Claude Code's managed settings. Setting `claudeCodeProcessWrapperEnabled` to `true` in Claude Desktop's configuration turns the corporate launcher on for Code sessions, and naming it is a separate step with two forms: the `processWrapper` setting, or the variable `CLAUDE_CODE_PROCESS_WRAPPER` inside the `env` block.

Be careful when you add the key. New Claude Code managed settings can replace the policy that Claude Desktop applies, and that includes the sandbox. Follow the documented procedure titled "Add a key to Claude Code managed settings" when you make this change.